A support-tools engineer embeds Claude Code in his application through the Agent SDK. He exports its events to a logging backend but never set up span export, and he wants to find the events that belong to one customer request in his application's trace.

He doesn't need a traces exporter for this. In Agent SDK and `claude -p` sessions with `TRACEPARENT` set in Claude Code's environment, each OTLP event log record carries `trace_id` and `span_id` values that join it to the calling application's trace. This holds even when `OTEL_TRACES_EXPORTER` isn't configured.

His application passes its active W3C trace context as `TRACEPARENT` when starting the session, and the logging backend correlates events with the rest of the trace by those values. The behavior is part of Claude Code's beta tracing feature. Interactive sessions ignore inbound `TRACEPARENT`.